**New to Claude Code here. There's a little line of advice that shows up under the spinner while it's working. Can I get rid of it?**

Yes. Those are spinner tips, one-line hints such as "Use /config to change your default permission mode (including Plan Mode)", and the `spinnerTipsEnabled` setting controls them. Set it to `false` in your user settings file, `~/.claude/settings.json`, which applies to you in every project on the machine:

```json
{
  "spinnerTipsEnabled": false
}
```

The tips stay off unless a higher-precedence source sets the key to `true`. User settings are the lowest level, so a shared project file, a project local file, the `--settings` flag, or your organization's managed settings can each turn the tips back on.